Accept edits mode in Claude Desktop's Code sessions changed in v18.57950.2, released on 2026-12-09. From that version, the mode asked for approval before running the `mv` command. There was one exception: when an allow rule approved the command, Code ran it without the question. `Bash(mv *)` is an example of such a rule.